When a response from Claude Opus 4.7 must run past the 128K-token ceiling of the synchronous Messages API, the Message Batches API offers a beta route to as many as 300k output tokens. Eight other models share this option: Claude Opus 4.6, Opus 4.8, Opus 5, Opus 5.5, Sonnet 4.6, Sonnet 5, Sonnet 5.5, and Haiku 5.5. The larger limit applies to batch requests that use this beta header:

```
output-300k-2026-03-24
```